Rosa supports a team of analysts who use Claude Code with a backup model configured. One analyst asks why an odd API error sometimes resolves itself, while a rate-limit message always stops the turn straight away.

The difference comes from Claude Code 2.1.166 (June 6, 2026). That release began retrying a turn once on the fallback model when the API rejects it with an unexpected non-retryable error. The fallback model is the substitute configured with the `fallbackModel` setting or the `--fallback-model` flag. It is a single retry.

Four kinds of error are excluded and still surface immediately: auth, rate-limit, request-size and transport errors. Rosa explains that the analyst's rate-limit message belongs to that group, so this retry doesn't cover it, and neither would a sign-in failure or an oversized request.